Tasks involving money, important files, or messages sent in the user's name call for close review of what Claude in Chrome does, or a move to "Manually approve," because no permission mode replaces the user's judgment. That caution applies even with a safety check that examines each action in advance and that went through extensive testing, outside security experts included. The mode with that check is "Automatically approve," which lets Claude work without constant interruptions while keeping a safeguard absent from "Skip all approvals."